**A missing email on a flagged message's sender**

An empty email for the sender of a flagged message is expected in several situations on Claude Platform. Organizations without a parent organization get `null` every time, and those with a parent may still get it. Even a filled-in address points only to the account that was used, not to the prompt's author, whom you find through your own logs. In message reads from Anthropic's beta Safety Cases API, this is the `email_address` field of a `user_actor`.